ProfAI is an AI-powered coach from Section, an AI workforce transformation company, and it is built on Claude. Anthropic's case study describes it as delivering personalized, contextual learning at scale, and said Section was launching it through its partnership with Anthropic. COO Taylor Malmsheimer said of it, "With AI, we've been able to recreate the value of a personal, 1-on-1 tutor for every single student."